**Timeline: Zoom Layers API features by client version**

The Layers API is the part of the Zoom Apps SDK for immersive video layouts and camera overlays. This timeline follows the version history in the Layers API reference of the Zoom plugin (anthropics/knowledge-work-plugins). A cutout is the shape in which a participant's video is drawn.

- **Zoom client 5.9.0 (SDK 0.16):** The core Layers API arrived.
- **Client 5.9.3 (SDK 0.16):** `cutout: "person"` was added; it removes the participant's background.
- **Client 5.10.6 (SDK 0.16.11+):** `drawWebView()` and `clearWebView()` arrived. This is the one entry in the version history whose SDK requirement is more specific than 0.16.
- **Client 5.11.0 (SDK 0.16):** `cutout: "rectangle"` was added.
- **Client 5.11.3 (SDK 0.16):** The `"circle"`, `"square"` and `"verticalRectangle"` cutouts followed.
- **Client 5.13.1 (SDK 0.16):** Camera Mode arrived.
- **Client 5.13.5 (SDK 0.16):** `cameraModeMirroring` arrived, the latest client version in the list.

Camera Mode works differently from Immersive Mode, the view that covers the entire meeting. An immersive context renders on-screen in a standard WebView and measures positions in CSS pixels. Camera Mode renders off-screen (OSR, Off-Screen Rendering) in CEF, the Chromium Embedded Framework, and measures positions in raw pixels relative to its `renderTarget` dimensions.

The two also follow different rules about running together. Only one immersive context can be active at a time. Camera Mode, however, can run simultaneously with Presentation mode, which is the `immersive` view combined with the `rectangle` cutout.